A firmware engineer suspects that his router software, freshly installed with nothing changed, exposes old code that ordinary use never needs. The Claude Security plugin for Claude Code addresses this in the first stage of its attack surface analysis, called default attack surface reduction. That stage looks for code that the default configuration reaches but default functionality never uses.

It delivers two things: patch files that close that code off, and a regression suite to test those patches with. The suite matters because no patch from the analysis has been tested; the agents are told to read the code and to build, install and run none of it. He can run the stage as part of the full three-stage analysis or ask for it alone, then read each patch and apply it when he chooses.